Events are the subject of five tools available to Claude users who connect their Public investment portfolio: `get_event_summary`, `get_event_details`, `get_event_contract_bars`, `get_event_categories` and `get_current_event`. The connector that carries them is Public Holdings, listed in the Claude marketplace, where they sit beside tools for options, orders, quotes and tax lots.